# A Planning Conversation About Moving to Claude Opus 5.6

**Lead:** How many things can break if we change the model from Claude Opus 5.5 to Claude Opus 5.6?

**Engineer:** Eight. Claude Opus 5.6 requires 30-day data retention except for eligible organizations, and editing earlier turns returns an error by default. Structured outputs gain a stop reason for rare schema mismatches, and most nonstandard schema keywords return an error. Computer use on Amazon Bedrock requires the toolset. Some MCP server names are rejected, fast mode requests can fail, and extended batch output isn't available.

**Lead:** Can we learn which ones apply without touching the repository?

**Engineer:** Yes. This command has Claude check what would break and tells it not to edit code:

```text
/claude-api list what breaks moving to claude-opus-5-6. Don’t edit code.
```

**Lead:** Who counts as eligible on retention?

**Engineer:** Organizations eligible to use Claude Opus 5.6 with zero data retention, or ZDR. Claude Opus 5.5 has no such requirement. Anyone on Legacy ZDR or a cloud platform should check before switching whether retention must be turned on.

**Lead:** Our batch jobs send the `output-300k-2026-03-24` beta header.

**Engineer:** On Claude Opus 5.5 that header raises the output limit for batch requests. On Claude Opus 5.6 it does nothing, so a request with `max_tokens` over the standard limit returns an error. Our Go service spells it `MaxTokens`, as C# does; Java and PHP use `maxTokens`. We need to keep batch output within the standard limit.

**Lead:** And the chat endpoint that sets `speed: "fast"`?

**Engineer:** It gets an error if fast mode isn't available for that Claude Opus 5.6 request. We check availability before switching and update the requests that ask for it.